Lars runs a bot that archives lectures held over Zoom. It compiles cleanly, yet he cannot assume that it is able to capture raw audio and video each time it joins. He wants the program to ask while it is running.

Runtime capability testing is the approach in the Meeting SDK Linux guide of the partner-built Zoom plugin, found in anthropics/knowledge-work-plugins. The bot fetches the recording controller and applies two conditions:

```cpp
// Runtime capability testing
bool test_raw_recording() {
    auto* ctrl = meeting_service->GetMeetingRecordingController();
    return ctrl && ctrl->CanStartRawRecording() == SDKERR_SUCCESS;
}
```

Raw recording, which is what enables raw data access, counts as available only when `GetMeetingRecordingController()` returns a non-null controller and `CanStartRawRecording()` returns `SDKERR_SUCCESS`. If either condition fails, the function returns false.